UST, a global digital transformation company, cut its chip validation cycle time by 50–70%, the UST case study on claude.com reported. The reduction came on UST's hardware validation platform, where Claude Code running Opus 4.8 reads chip schematics and generates and runs regression tests. The case study adds that UST's goal is to make its pipeline even faster.